Cursor-driven incremental reads fetch Compliance API Activity Feed activities newer than a saved cursor, as in this cURL request:

```bash
curl --fail-with-body -sS -G \
  "https://api.anthropic.com/v1/compliance/activities" \
  -H "x-api-key: $ANTHROPIC_COMPLIANCE_ACCESS_KEY" \
  -H "anthropic-version: 2026-10-21" \
  --data-urlencode "limit=5000" \
  --data-urlencode "before_id=activity_01DeFgHjKmNpQrStUvWxYzAb"
```

The value of `before_id` is the `first_id` from the final response of the previous run, the one where `has_more` was `false`. Pass it unchanged. Cursors survive key rotation, so a value saved under an old key still works.